The outreach-composer skill in Anthropic's Small Business plugin tells Claude: "Always separate verified from inferred in the approval." Inferred contacts are those whose addresses have not been verified. In the skill's sample batch of 12 prospects, 3 contacts are inferred, so the closing question is "Approve all 12, approve the 9 verified only, or make changes?" The skill gives two reasons: the owner gets a real choice instead of an all-or-nothing one, and the owner cannot be expected to know about the domain-reputation risk.